# Troubleshooting organization-managed plugins in Claude Code

These entries apply when an administrator distributes plugins through Claude Code managed settings, using `extraKnownMarketplaces` to register a marketplace (a plugin catalog) and `enabledPlugins` to enable plugins from it.

**Some users can't get a marketplace hosted in a private git repository.**
Check whether each affected user has read access to the repository. Claude Code clones a git-based marketplace by running git on the user's own machine. The clone relies on stored credentials and shows no prompts, so the user is never asked to sign in. Where users have no account on the git host, distribute the plugins with a seed instead.

**The plugin keys are in one managed source, but a session doesn't apply them.**
Find out which source the session used. By default, Claude Code reads most keys from only one managed source, chosen in this order: server-managed settings, MDM policies, the managed settings file. It is also possible for a session to run without the server-managed settings. Repeat the plugin keys in every source the organization deploys.

**A field from a user's own marketplace entry has no effect.**
Compare names. When a managed marketplace entry has the same name as a lower-precedence entry, the managed one replaces the other entirely. Fields from the two are not combined, so a needed field has to be in the managed entry.

**A local plugin copy isn't the one in use.**
The `--plugin-dir` flag loads a plugin from a local directory for a single session. If the copy has the same name as a managed entry, the managed entry overrides it.